**The OpenSTAAD MCP Server**

The OpenSTAAD MCP Server connects Claude to Bentley STAAD.Pro. Bentley Systems Inc. makes it, and the Claude marketplace lists it as a plugin with an "Add to Claude" button. Its one-line description reads "MCP server for Bentley STAAD.Pro via the OpenSTAAD API", and each part of that line names a link in the chain: Claude uses the MCP server, and the server reaches STAAD.Pro through the OpenSTAAD API.

The purpose of the connection is to let Claude interact with a user's STAAD.Pro models and take on tasks that consume time. The listing names three examples: defining load cases, extracting data, and setting properties repetitively. It ends that list with "and more", so the three are illustrations of the work and not its limit.

The boundary comes from the API. Bentley Systems describes the server as fast and flexible, meaning that it offers minimal latency and can interact with every STAAD.Pro feature that the OpenSTAAD API covers. The qualifier matters when reading the claim: it extends to the features within the API's coverage, and it is Bentley's own description of its product.

In the marketplace, the plugin carries the developer tier "Verified". That tier marks plugins from developers whose identity Anthropic has verified, which in this case means Bentley Systems Inc.